# Code review: a marketplace entry for a Claude Code plugin

The change under review edits a marketplace entry, the marketplace's record for a Claude Code plugin. The plugin has its own manifest at `.claude-plugin/plugin.json`, which sets `"name": "deploy-tools"` and `"displayName": "Deploy Tools"`. The edited fields of the entry are:

```json
{
  "name": "release-kit",
  "displayName": "Release Kit",
  "strict": false
}
```

The author's stated goal is to rebrand the plugin as Release Kit everywhere, with `strict: false` added so that the entry's metadata wins.

**On `strict: false`.** This line doesn't do what the description says. `strict` decides whether the entry may add components to a plugin that has a `plugin.json`. Precedence for `defaultEnabled`, the display fields, `version` and `name` is fixed and doesn't depend on it. The setting also carries a risk. If someone later declares `commands`, `agents`, `skills`, `hooks`, `outputStyles` or `themes` in this entry, the plugin fails to load with `Plugin <name> has conflicting manifests`. Please remove the line so that the default of `true` applies.

**On `displayName`.** This part is correct. An entry's display fields override the manifest's with `strict` on or off, so `Release Kit` replaces `Deploy Tools`.

**On `name`.** The rebrand is only partial. With mismatched names, Claude Code namespaces the plugin's components, such as its skills, commands and agents, under the manifest name. They stay under `deploy-tools`, and `release-kit` becomes the name that the `enabledPlugins` setting uses. If the components should be namespaced under `release-kit`, change `name` in `plugin.json` as well. If only the label needs to change, keep the entry's `name` as `deploy-tools` and rely on `displayName`.